**Why would I need more `max_tokens` than the tokens I get back? A colleague says to double it for structured outputs on Claude Sonnet 5.6.**

Your colleague is right. With structured outputs and strict tool use on Claude Sonnet 5.6, a response can use more output tokens than it returns, so the visible result understates what was consumed. Estimate the output that you expect, count thinking as part of it, and set the limit to about twice that figure. For example, an expected 4,000 tokens of thinking plus JSON calls for a limit near 8,000. The parameter is `max_tokens` in the Messages API, `maxTokens` in the Java and PHP SDKs, and `MaxTokens` in the C# and Go SDKs.